Fields named `request_host` and `status` do different jobs when you read a `request completed` line from `mcp-proxy`, the proxy of a Claude Enterprise MCP tunnel. Use `request_host` for selection: the line you want carries the hostname of the connector under test. Use `status` for the result: it holds the response from your MCP server. For the connector URL `https://docs.abc123.tunnel.anthropic.com/mcp`, the hostname to match is `docs.abc123.tunnel.anthropic.com`.